**This is my first grant application, and I was planning to use every last hour and upload on the due date. Is there any reason not to?**

There is, according to the grant-rfp-writer skill in Anthropic's Small Business plugin, whose advice for grant and RFP responses is "Submit early." The skill describes traffic on the submission portal on deadline day as a real and recurring cause of missed submissions. It also warns that there is no appeal, so a response that misses the cutoff because the portal was busy stays missed. Uploading ahead of the due date keeps your application out of that deadline-day traffic.